Late in a migration, Hiro connects over SSH to a build server and starts Claude Code there for the first time. It asks him to sign in, but the browser step is aimed at the remote machine, and no page appears on the laptop in front of him.

The Claude Code login prompt has a shortcut for this case:

1. Press `c` at the login prompt to copy the auth URL, which is the web address of the sign-in page.
2. Open that URL in a browser on the local machine.
3. Paste the resulting code back into the terminal where Claude Code is waiting.

The same steps apply whenever the Claude Code login opens a browser on the wrong machine, whether or not SSH is the cause.